**Several entry points lead to the same connector sign-in choice**

People reach an MCP connector in Claude by different routes. One person opens its listing in the Connectors Directory. Another follows a connector suggestion that appears in a chat, in Cowork, or on the **Code** tab. A third uses a plugin containing the server address from the connector's listing. If the connector offers Claude as a sign-in option (beta) and the plan and app support it, adding the connector from places like these brings up the **How do you want to sign in?** dialog box.